**When neither code execution nor tool access should leave your boundary**

If both the agent's running code and its tool access have to remain inside your boundary, Claude Managed Agents (beta) calls for two features together: a self-hosted sandbox for execution and an MCP tunnel for the MCP servers. A self-hosted session is not tied to tunnels, however, since public MCP servers work with it too. You can also go without a tunnel entirely by letting the worker, your process that executes the session's tool calls, serve the MCP server wrapped as custom tools.